Mariana runs a small print shop and asked for a code-generated pattern for her window display. Her worry was that it would come back as scattered dots that looked like television static.

The algorithmic-art skill in Anthropic's anthropics/skills GitHub repository addresses that worry in its craftsmanship requirements. A skill is a folder of instructions that Claude loads for a specialized task, and this one covers generative art written in p5.js. It tells Claude to create algorithms that feel as if they emerged through countless iterations by a master generative artist. In practice that means tuning every parameter carefully and making sure each pattern emerges with purpose. The skill states the aim bluntly: "This is NOT random noise - this is CONTROLLED CHAOS refined through deep expertise." Randomness is an ingredient, but deliberate choices are meant to shape it.